**Choices that stick: permanence in App Attest app integrations**

An app integration is the record in the Claude Console that registers an iOS or macOS app for App Attest, the method that lets a genuine installation call the Claude API from the device. Two things about an integration cannot be reversed, and a third determines how widely a reversal would be felt.

The first fixed choice is the workspace. When the integration is created, the **Workspace** dropdown selects the workspace that pays for the app's usage. Each integration belongs to exactly one workspace, and that assignment can't be edited afterward. Not every workspace qualifies: one with Anthropic Human Review turned off doesn't work with App Attest, so check that setting before choosing.

The second is revocation. Revoking is the way to stop an app that has been compromised or retired. The access tokens already issued under the integration are revoked, and devices lose the ability to request new ones. No undo exists. The route back to access is a new app integration, whose client ID (`clid_...`) must then be put into an updated version of the app.

Grouping sets the reach of that second step. An integration holds an Apple Developer Team ID together with at least one bundle ID and at most 32. A revocation applies to all of those bundle IDs at once. A publisher that lists 12 apps in one integration therefore cuts off all 12 when it revokes because of a problem in one, and every app that should keep working needs the new client ID.

Apps reach App Attest through the Claude for Foundation Models Swift package, a beta that requires the OS 27 betas and whose APIs might change during the beta.